Someone checking which tier Caylent, Bounteous, CI&T, Entelect, Classmethod or Aivar Innovations Private Limited holds as a Claude service partner will find the same answer for each of them. On the Service partners page of the Claude marketplace, which groups firms as Global Premier, Preferred or Select, these six are among the partners in the Preferred tier.